A credential's secret in a Claude Tag Bundle isn't readable by API. Bundles are named sets of access for Claude in Slack, and credentials for outside services are among the parts that the Claude Tag API (beta, Claude Enterprise organizations only) can change. Changing is different from reading back: no endpoint returns the secret, and that includes the ones that list Bundles or retrieve a single Bundle by its `capp_` ID.